**Q: Dana logged in to our app using her Claude account. Her company has a Claude organization, so that links the company to us too, correct?**

No, those are two different kinds of link in Claude Platform OAuth, which is still a beta. Dana's login involves a sign-in connection, which ties a person's Claude account to your app. Linking her company calls for a customer's connection, which ties the company's Claude organization (its organization account with Anthropic) to one of your user profiles, the records in your own Claude organization that stand for your customers.

Both kinds are connections with IDs starting with `ocon_`, but they aren't interchangeable. The access token from Dana's sign-in connection can't bill anyone, while one from the company's connection can bill that company only.